**List Work Items on Claude Models on Google Cloud (Anthropic managed)**

List Work Items (beta) on Claude Models on Google Cloud (Anthropic managed) is reached through `claude.googleapis.com`. The URL carries the Google Cloud project, the `global` location and the workspace ID, followed by `/invoke` and the endpoint path. The bearer token comes from `gcloud auth application-default print-access-token`, in place of the environment key.

```bash
curl https://claude.googleapis.com/v1/projects/$ANTHROPIC_GOOGLE_CLOUD_PROJECT/locations/global/workspaces/$ANTHROPIC_GOOGLE_CLOUD_WORKSPACE_ID/invoke/v1/environments/$ENVIRONMENT_ID/work \
    -H 'anthropic-version: 2026-10-21' \
    -H 'anthropic-beta: managed-agents-2026-04-01' \
    -H "Authorization: Bearer $(gcloud auth application-default print-access-token)"
```